A genealogy site's research agent on Claude Managed Agents searches parish records through a custom tool, one that the site's own process executes. The developer has the search working but wonders how the agent will know which request an answer belongs to, and has started inventing a request counter to put in the reply text.

No counter is needed. The `agent.custom_tool_use` event has an `id`, and the reply refers to it. Send a `user.custom_tool_result` event whose `custom_tool_use_id` is that `id`, with the output in `content`. In the TypeScript SDK, where `event` is the allowed tool-use event and `result` is the search output:

```ts
await client.beta.sessions.events.send(session.id, {
  events: [{
    type: 'user.custom_tool_result',
    custom_tool_use_id: event.id,
    content: [{ type: 'text', text: JSON.stringify(result) }],
  }],
})
```

The structured search output travels here as a text block, which is why the example serializes it with `JSON.stringify`.